**Building a notification step into your unlink process**

Your offboarding checklist should include a message to the customer each time you end their connection. Anthropic's email can't replace it, for two reasons. First, the email goes out only for back-end unlinks, whether through `auth.claude.com` or the Claude API, and is addressed to members with the Admin or Billing role. An unlink made in the Claude Console triggers none. Second, neither sending nor delivery is guaranteed. These rules govern unlink emails in Linked billing, a part of the Claude Platform OAuth beta service.